# Design Note: A Claude Connector for a Cloud Inventory Application

**Goal.** Let customers of our cloud inventory application work with their stock lists from Claude, using a server built on the Model Context Protocol (MCP). Customers who add the server will see it in Claude as a connector.

**Server type: remote.** A remote MCP server is hosted on the internet and suits web services and cloud applications, which describes our product. We considered a local MCP server and set it aside. Local servers run on the user's device and fit desktop integrations and local tools, and our application is neither.

**Tools.** In MCP, tools are the actions Claude can perform, for instance search, create, and modify. Our first release offers three: searching stock items, creating an item, and modifying an item's quantity. Each will declare both required annotations, `readOnlyHint` and `destructiveHint`.

**User control.** Every person who uses a Claude connector keeps three controls, and our help text should explain them:

- Each customer authenticates this connector individually, separately from any other connector.
- A customer's permissions mirror their access in our application. A clerk who cannot edit quantities in the application has the same limit when working through Claude.
- Disconnecting is possible at any time.

**Distribution.** Organizations can submit MCP servers to the Connectors Directory to make them more broadly available. We plan to review the directory's requirements and submit once the three tools are finished.